**Can I export what my agent did in a session so I can attach it to a bug report?**

You can, from the transcript in the Claude Console session viewer. For a Claude Managed Agents (beta) session, the transcript lays out the conversation grouped by model request. It includes the thinking, each tool call with its inputs and results, and message text as it streams. You can filter the events, and you can copy them or download them as JSON, which gives you something to paste or attach to the report. Opening the viewer requires the Developer or Admin role.